**Q: Our cluster is GitOps-managed. If I scale things down by hand to roll back self-hosted Claude Managed Agents, will they stay down? And when can syncing resume?**

Not necessarily. When a tool such as Argo CD manages your Kubernetes deployment, its automated sync can revert your changes and bring back the components that you stopped. Disable automated sync before you begin replacing the new release with the old one. Two conditions must both hold before you enable it again: everything is running again, and the source that the tool syncs from matches what you deployed.